To create, read, change, remove or list roles in a Zoom account, an integration works with five base OAuth scopes. Creating a role maps to `role:write:role`, getting role information to `role:read:role`, updating it to `role:update:role`, and deleting a role to `role:delete:role`, while listing roles maps to `role:read:list_roles`. All five come in `:admin` and `:master` versions too, such as `role:delete:role:master`. These pairings are recorded in the Roles table of the Zoom plugin's `granular-scopes.md` in anthropics/knowledge-work-plugins.